**Q: What sensors are in the Gambit Robotics kitchen device?**

Gambit Robotics built a custom hardware platform with an RGB (color) camera, a thermal camera, and a microphone and speaker. According to Anthropic's case study on the company, Claude processes these inputs to guide users through any recipe, wherever it comes from, in real time. Vision and thermal data are what Claude uses to watch the stove during a session, so its guidance follows what is actually happening there. Voice is also one of the ways a user can give the device a recipe, along with a photo or a URL.